Moving a script that lists Claude rate limits onto Google Cloud's Anthropic-managed offering means swapping two settings. The host `https://api.anthropic.com` gives way to the platform's own base URL, and the Admin API key gives way to the platform's credentials. The script should rely on the endpoints that read limits, which are the ones callable on that platform. These conditions apply to the Rate Limits API on Claude Models on Google Cloud (Anthropic managed).